**How a disabled computer member disappears from the schema**

When a member of the computer tool family is disabled through `configs` in Claude's beta Messages API, it no longer appears in the schema of the tool that the model is served. Without any such override, all members are on, zoom among them. Both behaviors belong to the computer toolset, whose type is `computer_toolset_20260801`. An entry with nothing disabled serves the family's tool with every member present:

```json
{
  "type": "computer_toolset_20260801"
}
```